The handoff cycle is what Anthropic's article on Slack's human-agent teams calls the core rhythm of such a team. Agents powered by Claude in Slack handle the production work, namely drafting, summarizing, monitoring and preparing, and pass the results to a person. That person reviews, decides and redirects, then hands the work back so the agents can carry out the next step.